Six points of cache-read share disappeared, from 91% of prompt tokens down to 85%, when a Claude Sonnet 5 triage agent was reconfigured while its session was under way. Anthropic measured this on August 24, 2026, using the 5-minute prompt cache. Behind the drop were two batches of tokens that had been cached already and had to be written once more: 39,000 for one edit and 60,000 for the other. The first edit was a change to top-level effort, and the second was adding a tool.